A new hire at a museum audio-guide company is asked to put together a reading list before the team decides whether to build its own checker for Anthropic's signed record of access events. His worry is that the design is proprietary and can only be learned by trial and error.

The Access Transparency transparency log, a beta feature for eligible customers that is read through the Compliance API, rests on four public specifications. C2SP tlog-tiles (https://c2sp.org/tlog-tiles) and C2SP signed note (https://c2sp.org/signed-note) define the wire formats for tiles, entry bundles and checkpoints, the signed statements that commit to the log's contents. RFC 9162 gives the Merkle tree, inclusion proof and consistency proof algorithms. RFC 8785 is the JSON Canonicalization Scheme used for leaves, the entries that events become. If the team decides against building, Anthropic's open-source verifier `axt-verify` is available at https://github.com/anthropics/axt-verify.